**Telling Claude where to put a user's file**

A construction-software developer, Amara, wants users of her Claude connector to attach site drawings to a project. Her tool must answer with an address for the drawing.

The experimental File Uploads and Downloads extension (breaking changes expected) splits an upload into two calls. With the low-level Python `Server` in `mcp` 2.3.0, `params.request_state is None` marks the first call. A call that carries `request_state` goes to her own `second_call` function. The first call returns an upload target:

```python
FILES = "io.modelcontextprotocol/files"

file = params.arguments["file"]
url, request_state = await create_target(params, ctx)
target = {
    "fileId": file["id"],
    "url": url,
    "headers": {"Content-Type": file["mimeType"]},
    "credentials": "omit",
}
return {
    "resultType": "input_required",
    "requestState": request_state,
    "_meta": {FILES: {"uploads": [target]}},
}
```

Amara writes `create_target`, which returns a signed URL and the request state. Before this code, she refuses a first call whose file includes `data`, using a `complete` result with `isError: True` and a valid `content` list.